**Briefing: Upload-Time Values in Claude Compliance API File Metadata**

Two fields in the Claude Compliance API's chat file metadata record the state of a file at the moment of upload: `md5` and `purview_sensitivity_labels`. Each comes with limits on how far it can be relied on.

**The stored hash.** `md5` is an MD5 hash in lowercase hex, taken of the file's preferred downloadable variant and recorded at upload time. When no stored hash is available, it is null. A second hash exists: the `/content` endpoint, which downloads the file, sets a `Content-MD5` header in base64 per RFC 1864, computed over the exact served bytes. In a disagreement between the two, the header is authoritative.

**The labels.** `purview_sensitivity_labels` gives the Microsoft Purview sensitivity labels that the file carried when uploaded, as Found, NotApplicable, Unreadable, NotChecked or null. Four cautions apply.

- Null means that no answer is available. It is always null for a project file, and it is also null if, for example, Anthropic had not enabled the field for the organization at the time of upload.
- A `type` of `found` does not by itself mean that a label was present. Rules looking for labeled files must examine the entries of `labels` as well. The absence of a label is established only by `found` together with an empty `labels`.
- An unrecognized `type` counts as an answer that is not known.
- The values are read from unsigned text inside the file. They are suitable for raising an alert, but they do not prove the file's classification.